A retired teacher named Walter likes the idea of Claude renewing his library books online, but one thing holds him back. If Claude signs in for him, he asks his daughter, does that mean Claude gets to read his password?

His daughter explains how saved logins for Claude's browser tasks divide the work, according to Anthropic's changelog entry of Dec 18, 2026. Saved logins is a beta feature that lets Claude's cloud browser sign in to a site with a login the user saved earlier. The browser is the part that enters the password, and password fields are hidden from Claude.

She adds that who can open the stored password is a separate question. By default it is locked with Walter's passkey. If he sets a login to Always allow, Anthropic holds the encryption key and can open that password.